Someone choosing a skill from the Arcjet plugin for Claude to add security protection should know that three of the options carry a deprecation notice. One targets AI/LLM endpoints (`add-ai-protection`), one targets agent tool calls and other non-HTTP code paths (`add-guard-protection`), and one targets server-side routes (`add-request-protection`). In every case the marketplace listing directs users to one successor, the `arcjet` skill.